The Product Counsel Plugin, kept in the `product-legal` folder of Anthropic's claude-for-legal GitHub repository, handles four product legal workflows: launch review, marketing claims review, feature risk assessment and fast "is this a problem?" triage. Its design centers on a risk calibration learned from the company's own launch review history. As a result, its reviews reflect what blocks a launch at that particular company instead of applying a generic standard.